**Q: Writing the status handler for EFS onboarding. How should it treat `pending`, `active` and an empty `programs.efs`?**

Retrieve the user profile with `GET /v1/user_profiles/{id}` and branch on what it reports for Enterprise Frontier Safeguards (EFS):

* **`programs.efs.status` is `pending`:** Anthropic hasn't decided. Keep the customer's requests out of the workspace with EFS on, and check again later.
* **`programs.efs.status` is `active`:** The customer is approved. Continue only after two features, `storage` and `human_review_exemption`, are `active` as well.
* **`programs.efs` is `null`:** The customer has no EFS status. Python and Rust show this as `None`, Ruby as `nil` and Java as `Optional.empty()`.

A third status value, `rejected`, means declined or withdrawn, and the customer is treated as one without EFS.